"My coworker saved all her chats to a file, but I don't have that button," reads a ticket to an agency's IT help desk. The employee, a grants officer about to switch computers, has opened Settings in Claude Desktop and found the Import and export page, with no Export button on it.

In Claude Desktop connected to Claude for Government, Export writes your data to a zip file that you import on a new computer. When the button is missing, there are two things to do, in this order. First, update Claude Desktop, since the move needs an up-to-date app on both computers. Then ask your administrator, because moving data to a new computer is an optional feature that an administrator can turn on, and it works only if the organization allows it.